The quality standards of the privacy-legal policy-monitor skill (anthropics/claude-for-legal) set expectations for the policy text it suggests. The language should match the voice and style of the existing privacy policy, which means reading the actual policy document before drafting, not just the summary in the plugin's config CLAUDE.md. It should also be specific enough to be meaningful without being so specific that routine changes break it. The skill notes that "service providers who assist us in operating our business" ages better than naming every vendor.